**Q: Is Claude Platform OAuth stable enough to build our production billing on? We want to use Linked billing.**

Treat it as prerelease software. Claude Platform OAuth, which includes Linked billing (linking a customer's Claude organization so that their Claude usage is billed to them), is a Beta Service. Its endpoints, parameters and behavior can change while the beta runs, and Anthropic states that it might not be suitable for production use. It is provided under your agreement with Anthropic, such as the Commercial Terms of Service, together with the Service Specific Terms. If you build on it now, expect that the requests you write today, including token refresh calls and per-customer credentials, may need changes before the beta ends.